`try_next()` pulls the next event from a Claude API stream in the Anthropic Rust SDK (beta). It sits in a `while let Some(event)` loop, and inside the loop `text_delta()` supplies the text to print when the event has any. If the stream was opened with `accumulate()`, which builds the message from the events, `final_message()` after the loop returns the finished message with its `usage.output_tokens`.

```rust
let mut stream = client.messages().create_stream(params).accumulate().await?;
while let Some(event) = stream.try_next().await? {
    if let Some(text) = event.text_delta() {
        print!("{text}");
    }
}
let message = stream.final_message().await?;
println!("\n{} output tokens", message.usage.output_tokens);
```